For a developer-onboarding tool, an engineer wants a button that starts an agent and has it report what is in its working directory. Her draft handler makes one request to set things up and another to give the instruction, and she would prefer a single call.

Claude Managed Agents (beta) supports this through `initial_events`, an array of events sent to a session as it is created. A session is an agent instance within an environment, both created beforehand. With the Python SDK:

```python
seeded_session = client.beta.sessions.create(
    agent=agent.id,
    environment_id=environment.id,
    initial_events=[
        {
            "type": "user.message",
            "content": [
                {"type": "text", "text": "List the files in the working directory."}
            ],
        },
    ],
)
```

The event's `content` is a list of blocks, here a single `text` block. Since the list of events is non-empty, the session is created in the `running` status and the second request goes away.